`traces` is a field of the `BetaTelemetryDestination` object that the Claude API returns from the beta endpoint `POST /v1/organizations/telemetry_destinations`, which registers an OpenTelemetry destination for an organization. The field groups four settings for the traces that the destination receives. `content_mode` describes what the exported spans contain, `enabled` says whether traces are delivered, `endpoint_url` holds an optional full traces URL, and `max_content_bytes` caps the content in one span.

```json
"traces": {
  "content_mode": "metadata_only",
  "enabled": true,
  "endpoint_url": "endpoint_url",
  "max_content_bytes": 0
}
```

The block shows the response shape with placeholder values.